Data assembled at runtime, such as several log lines joined into one string, has no path on disk to point to. The Claude Files API still accepts it from Ruby: supply the content along with a name and a type. In the Anthropic Ruby SDK (1.64.0 or later, no beta header), those values are the `filename:` and `content_type:` keywords of `Anthropic::FilePart.new`.

```ruby
log_text = ["job started", "job finished"].join("\n")

part = Anthropic::FilePart.new(log_text, filename: "job-log.txt", content_type: "text/plain")
file = client.files.upload(file: part)
```